A voice assistant needs answers that arrive quickly and still read well. The Claude Cookbook's ElevenLabs notebook meets that need with two choices in its Anthropic Python SDK request. One is setting effort to `"low"`, which is passed inside the `output_config` parameter. The other is the model, `claude-haiku-5-5`. In the call below, `anthropic_client` is an `anthropic.Anthropic` client and `transcription.text` is the ElevenLabs transcript of the user's speech:

```python
anthropic_client.messages.create(
    model="claude-haiku-5-5",
    max_tokens=1000,
    output_config={"effort": "low"},
    messages=[{"role": "user", "content": transcription.text}],
)
```